**If a customer brings their own bucket and key for Claude EFS, can we drop the user profile ID from their requests?**

No, keep sending it. Requests to a workspace with Enterprise Frontier Safeguards (EFS) on carry a user profile ID in both arrangements: when your company holds the key and bucket, and when the customer does. In the second case, requests bearing that customer's user profile ID go to their linked workspace.

A user profile is an API record. Its job is to let Anthropic tell the requests of one customer, or one application, apart from your company's own requests and from those of your other customers. This applies to offering EFS to customers, which is a beta feature that Anthropic must approve your company to offer.